An education policy adviser is about to drop a study and its supplementary spreadsheets into a chat with nothing more than "check this". The study's findings surprised him, and he may lean on them in a briefing.

When uploading a paper and its supplementary data files for Claude to verify in Claude.ai, he should describe why he is examining it. One sentence of purpose does the job, for example:

```
These results seem surprising and I want to understand them better.
```

Someone planning to rely on a paper heavily might write "I'm considering citing this extensively" instead. With his reason stated, he goes on to ask Claude to extract the paper's statistical claims, rerun each analysis on the data, and show whether the reported and calculated results match.